# Troubleshooting: problems after adding `sensitivityLabels` for Claude Desktop

`sensitivityLabels` is the field in a local Microsoft 365 connector entry (in `managedMcpServers`) that lists Microsoft Purview sensitivity labels Claude must not read or change.

**The connector is turned off.** The list isn't valid, and the connector stays off until someone fixes it. `main.log` in Claude Desktop's logs directory names the problem.

**Nothing is blocked, and no error appears.** A list in the wrong place, or under a misspelled field name, blocks nothing, and managed devices display no error. Read `main.log` here too. Also check the app version, because releases before 2.37337.1 ignore the list. A device on the `staggered` release channel gets releases later and may still be behind.

**Files are blocked, but labeled email is readable.** File checks start with Claude Desktop 2.37337.1, while email checks start with 5.1231.0. A device between those versions needs an update.

**The list is correct but seems inactive.** Before 20.24353.0, Claude Desktop picks up the list only when it restarts. From 20.24353.0 on, it takes effect at the next configuration check. To confirm that it loaded, search `mcp-server-office365-builtin.log`, in the same logs directory, for `"event":"local_label_policy_loaded"` and compare `"labelCount"` with the number of labels you entered. Then have Claude try two files, one with a listed label and one without; only the second should be readable.

**The Claude apps gateway won't start.** A gateway earlier than Claude Code v2.1.321 fails to start when its policy contains `sensitivityLabels`. Every replica needs v2.1.321 or later before the field is added. In the policy, `managedMcpServers` should be a YAML list and not one quoted string, and each policy with a Microsoft 365 entry needs its own copy of the labels.